**No billing versus no credit in Claude Platform linked billing**

Two customers of your app may both be unable to pay, and the Claude API reports them differently. One has a new Claude organization that linked with billing not yet set up. The other has billing set up and no credit. Buying credits on the Claude Console Billing page addresses both situations, though the purchase may not apply right away, and a continuing refusal of either kind calls for a later attempt. In linked billing (beta), the first customer produces `403 user_profile_not_billable` and the second produces `402 linked_organization_spend_limit_reached`.